A hotel chain audits the web pages of 120 properties for outdated amenities. Its lead agent hands one property to each helper, yet the job moves in waves, and the developer has started writing prompt rules about how to queue the next wave.

The waves come from the roster, the list of agents in `subagents.predefined_agents` of Claude Managed Agents (beta). A session holds 25 child threads at once, so a roster facing more pieces than that has to batch them. A dynamic workflow run avoids this: the agent writes a program, the server runs it in the background, and its agents work through all 120 pieces in phases without batching.

```json
{"type": "multiagent_20261001",
 "workflows": {"type": "enabled", "predefined_agents": ["agent_abc123"]}}
```

A run does not use the roster, so the auditor agent is listed under `workflows.predefined_agents`. The `system` prompt says when to start a run, and the session needs a budget.